Giving different kinds of Claude Managed Agents different network limits takes more than the single `policy.yaml` that Anthropic's `openshell` quickstart applies to all sessions in NVIDIA OpenShell sandboxes. The extra parts are a ceiling, meaning a signed maximum of network access per kind of agent; a proof that policies do not exceed it; and a record of proofs and decisions. A reference for all three lives in anthropics/claude-quickstarts under `managed-agents/self-hosted-sandboxes/openshell-policy`, the `openshell-policy` quickstart.